**Glossary: fields of the Claude API text editor tool**

**`type` and `name`.** The two fields that identify the tool in its declaration: `{"type": "text_editor_20250728", "name": "str_replace_based_edit_tool"}`.

**`input_schema`.** A field you do not pass for this tool. Anthropic defines the schema, and it is built into the model.

**`max_characters`.** An optional field on the declaration that caps the output of `view`.

**`command`.** The field of `tool_use.input` that says what Claude wants your code to do. It holds `view`, `create`, `str_replace` or `insert`.

**`view`.** Returns a file's contents or a directory listing.

**`view_range`.** An optional input that accompanies `path` on a `view`.

**`create`.** Writes a file, or overwrites one, with the content in `file_text`.

**`str_replace`.** Swaps a single occurrence of `old_str` for `new_str`.

**`insert`.** Adds text following a given line.

**`insert_line`.** The line after which an `insert` places its text. A value of `0` stands for the beginning of the file.

**`insert_text`.** The text that an `insert` adds.

**`path`.** The input common to all four commands. It is untrusted model output and must be verified as lying inside the project root before the command runs. Never hand the raw value to `open()`, `writeFile` or `unlink`.

**Project root.** The fixed directory to which the handler confines every file operation.

**Escape.** A `path` that leads out of the project root, which the handler rejects. Forms include `..`, symlinks, absolute paths outside the root, and URL-encoded traversal like `%2e%2e%2f`. Detect them with the path utilities built into your language. In Python, call `pathlib.Path.resolve()` and then test `.is_relative_to(root)`.